**Q: D&B Hoovers in Claude: which data types?**

Seven kinds of D&B data are named in the connector's Claude marketplace listing:

- company profiles
- contacts
- financials
- news
- trigger events
- technologies in use
- website visitor intelligence

The D&B Hoovers connector makes these accessible directly within Claude. The listing introduces them with the word "including," so the seven are presented as examples of what is available and not necessarily as the full set. It describes the data as "trusted D&B intelligence," which is the listing's own characterization. The connector as a whole is aimed at sales and revenue teams working with buying signals.